**Adapting a Claude Code skill to the active effort level**

A Claude Code skill may want to give different instructions depending on whether effort is set to `low`, `medium`, `high`, `xhigh`, or `max`. For that, the skill's content has to contain the level that is currently active. Writing `${CLAUDE_EFFORT}` in the `SKILL.md` body does this, because Claude Code swaps the variable for the current level.

```text
Effort is ${CLAUDE_EFFORT}. At low, give a short summary. At max, review every changed file.
```